A learner who has finished the 4D Framework lesson in Claude Academy's AI Fluency for Students has seen an introduction to Delegation, Description, Discernment and Diligence, not the complete treatment. For a full breakdown of the four competencies and many practical exercises, the place to go is a different course, titled "AI Fluency: Framework and foundations".